A contractor named Tobias is writing the shutdown path for a sales-call summarizer. His code already asks Zoom to end the live media feed, but he doesn't know what comes back, so he can't decide when to free his resources. The Zoom plugin in Anthropic's knowledge-work-plugins repository answers this in its RTMS connection reference. After a backend sends `STREAM_CLOSE_REQ` on the signaling socket, the WebSocket that carries RTMS control messages, it should expect two things in order. First comes a `STREAM_CLOSE_RESP` message. Normal connection shutdown and cleanup follow it. Tobias can therefore wait for `STREAM_CLOSE_RESP` as the reply to his request and treat the connection closing afterward as the expected end of the stream.